**Decision guide: first output turn or revision turn?**

Anthropic's `k12-lesson-differentiation` skill produces a teacher plan and three tier documents, and what it asks of Claude depends on whether those four documents are being delivered for the first time or revised.

**If this is the first output turn:**
- Read `references/output.md` in full, since it contains the hard requirements for every document's content, and follow it with `references/differentiation-json.md`. Both reads come before any document is built.
- In the closing chat message, offer 3–4 ways to iterate, each one short line and each specific to this lesson. A fourth intervention tier below the prerequisite, scope tightened to the exit ticket only, IEP-goal-specific scaffolds, and a tiered ELD layer with WIDA-banded sentence supports are the skill's examples. The FA follow-up prompt from the reference file for the lesson's subject has to be among the options.

**If this is a revision turn:**
- Go back to `references/output.md` and read it again.
- Begin with targeted edits to `differentiation.json`, the baseline behind all four documents. Shared content is changed one time, in `shared`, so that every document pulling it follows identically.

**In either case:**
- Ask whether the teacher is satisfied with all four artifacts or would like changes. This question is required on every output turn, revisions included.
- Put the closing items in the chat message, because text that appears only in the printed plan does not meet the requirement. The skill's order is the learner-variability statement, then the lesson-specific next steps, then the satisfaction ask; the first two are tied to the first output turn.

**When to stop:** the skill is complete at Step 6, once the teacher confirms satisfaction with all four documents.